**Dropping between-call commentary: a candidate, with a risk**

An instruction not to write commentary between tool calls reduces the output tokens that a Claude API agent generates, and every unwritten token shortens the time to finish. It is a candidate for testing only where nobody reads that text. The saving can come at a price in quality, because commentary can help keep the model on track during long tasks. An eval is what shows whether a given agent can do without it.